**Reply to a product manager: can we turn on fast mode for our Claude Opus features?**

Hi Dana,

Here is what the capacity picture looks like for fast mode on the Claude API, meaning requests sent with `speed: "fast"`.

First, access. Some models come with a default fast mode rate limit, and for those we wouldn't need to request access. That default covers only certain models and the usage tiers that qualify, so I'll confirm ours before we commit to a date. For the feature that runs on Claude Opus 5, fast mode is in research preview. Fast mode isn't available on Claude Platform on AWS at all.

Second, our standard-speed headroom tells us nothing here. Every model with fast mode is subject to fast mode rate limits, which are distinct from the standard ones. Ramp limits, which cap how quickly token usage on a model can grow, are also kept apart for fast and standard speed on the same model.

Third, splitting traffic between Claude Opus 5.6 and Claude Opus 5.5 won't double our fast capacity. On platforms where both have fast mode, they share one fast mode rate limit, so the editor feature and the chat feature would compete for it.

If we exceed a fast mode rate limit, the API answers with a 429 and a `retry-after` header, and the client waits that many seconds. I'll chart usage from the `anthropic-fast-*` response headers. You can look up the limits yourself on the Claude Console's Rate limits page, `platform.claude.com/spending/rate-limits`.

Ravi